**Valid and invalid canonical MCP server URIs**

A canonical server URI identifies a Model Context Protocol (MCP) server in the OAuth `resource` parameter. The MCP authorization specification, version 2026-07-28, treats these as valid:

- `https://mcp.example.com/mcp`
- `https://mcp.example.com`
- `https://mcp.example.com:8443`
- `https://mcp.example.com/server/mcp`, when the path component is necessary to identify an individual MCP server

Two forms are invalid: `mcp.example.com` is missing a scheme, and `https://mcp.example.com#fragment` contains a fragment.